**Q: Can I allow a host in Claude Desktop for only part of the app, say just Code? And does everything else stay blocked if I do?**

You can limit a host, but the rest doesn't stay blocked automatically. In Claude Desktop v20.3155.1 (2026-12-24), an entry of the `allowedEgressHosts` managed key (older name `coworkEgressAllowedHosts`) could for the first time be an object. The object has a `host` and at least one limit: `surfaces`, which takes `claude` and `code`, or `tools`, which takes `WebFetch`.

A list made of objects alone makes the rest count as unset. To keep the rest blocked, as an empty list does, also add `"none.invalid"` to the list.

Older Claude Desktop versions skip object entries. In a Claude apps gateway's `gateway.yaml`, don't use them under the older name, or the gateway won't start.